Fast mode is a latency lever on the Claude API that costs money. It acts on one term of the approximate breakdown of task time:

> task time = calls × time to first token + output tokens ÷ output speed + everything else

The term in question is output tokens divided by output speed. Producing fewer output tokens shrinks that same term and adds no cost, so it deserves consideration next to fast mode. Adding no cost refers to dollars only, and either change still needs an eval to show that quality held.